Why did the library catalogue bot search for the wrong author? The developer of this Claude-powered app can't say, because her test logs fold the search, its arguments and the results into one assistant message.

The trace format read by the claude-api skill's eval report separates those parts. In `traces/<id>_rep<k>.json`, the transcript of one test case, every tool call is its own turn with `"role": "tool_call"`. Its `name` identifies the tool, and `content` holds the arguments as a pretty-printed string. Extended thinking that preceded the call goes in that turn's optional `thinking` field. What the tool returned follows as a separate `"role": "tool_result"` turn.

```json
[
  {"role": "tool_call", "name": "search_catalogue",
   "content": "{\n  \"author\": \"Le Guin\"\n}",
   "thinking": "Look up the author first."},
  {"role": "tool_result", "content": "{\"matches\": 12}"}
]
```

Here `search_catalogue` is the app's own tool, so the reasoning, the arguments and the outcome can each be checked.